# Three credentials in an MCP-wrapping setup

Serving a private MCP server's tools as custom tools in Claude Managed Agents (beta) can involve three separate credentials. Each one belongs to a different connection.

**The Claude API key** (`ANTHROPIC_API_KEY`) is used in the first of two steps, when a script declares the server's tools on the agent. That script runs where you create agents, not on the worker host.

**The environment key** is used in the second step. The worker in your self-hosted sandbox authenticates with it, connects to the same MCP server, and serves the declared tools. This key authorizes posting custom tool results, so the API key can stay off that host. On Claude Models on Google Cloud (Anthropic managed), you write your own worker, and it uses Google Cloud credentials instead of the environment key.

**The MCP server's own credentials** matter only if the server requires authentication. They are configured on the MCP transport, under a name that depends on the language:

- In Python, configure the `http_client` that you hand to the transport.
- In TypeScript, after `npm install @modelcontextprotocol/sdk`, use `requestInit`.
- In Go, after `go get github.com/modelcontextprotocol/go-sdk`, use `HTTPClient`.

Since the worker makes the connection from inside your network, nothing outside needs an inbound path to the MCP server. Tool data still travels to Anthropic, though. Take an order-lookup tool: Anthropic receives its declared definition, the order ID sent as a call's input, and whatever status the worker posts back as the result.